**Getting a real request to travel through the tunnel**

To learn whether a Claude Enterprise MCP tunnel works, you need an actual tool call to cross it. Ask someone in your organization to help. After an Owner has added the custom connector, this member finds it in their own connector settings in claude.ai and signs in. Next they prompt Claude to use any one of that connector's tools, which produces the request you want to observe. The sign-in step starts from the button labeled **Connect**.